Same capabilities, same specifications, and the same pricing as Claude Fable 5.2, but available only after verification: that describes Claude Mythos 5.2. Anthropic runs verification programs, such as the Cyber Verification Program, and limits the model to organizations verified through them. There are two ways to ask for access, contacting the organization's account team or applying to whichever program fits the use case.